Amazon Bedrock, Google Cloud's Agent Platform, and Microsoft Foundry share one pattern for managing Claude Code costs. Spend shows up in your cloud billing console, and your cloud's budget controls are the way to cap it. To break usage down per user on these providers, use OpenTelemetry or an LLM gateway.